Every so often Claude Code shows Paolo a session survey while he is deep in a refactor, and he has fallen into the habit of dismissing it without reading. He keeps all his preferences in a settings file and would like to handle this one there too.

The key for this is `feedbackSurveyRate`. It is how the session survey gets turned off from a Claude Code settings file.

It differs from the neighboring privacy and telemetry controls in form. The switches that turn off usage metrics and error reports are environment variables (`DISABLE_TELEMETRY`, `DISABLE_ERROR_REPORTING` and `CLAUDE_CODE_DISABLE_NONESSENTIAL_TRAFFIC`), set in the shell or under the `env` key. For the survey, Paolo uses `feedbackSurveyRate`, which is a settings key in its own right.